**Runners and Agent Proxy pod in the same Kubernetes cluster. Anything extra?**

One addition applies when your Claude Code runners share a cluster with the self-hosted Agent Proxy's pod: set up an admission policy that rejects any pod in the runners' namespace that targets the nodes the proxy runs on.

This comes on top of the two conditions for using a pod at all, which must hold before any key goes into a Secret: apart from the cluster's own controllers and administrators, nothing else reads the proxy's secrets and nothing else changes the proxy. The first condition includes keeping other workloads off the proxy's node. The proxy is in public beta, and a VM is the choice when you can't confirm both conditions.